**"Send email" is too generic**

A button that says only "Send email" or "Archive emails" gives no recipient, invoice, sender or age limit, and the Claude Agent SDK email-agent demo treats both as too generic. The preferred form carries the details: "Archive newsletters from TechCrunch, Morning Brew, and Hacker News older than 30 days", or "Send payment reminder to ACME Corp for Invoice #2024-001 (15 days overdue)". This level of precision and context is what the demo expects of its Actions, the operations that users trigger with one click in chat.